**Before and after: what Rakuten reported changing with Claude Managed Agents**

Claude Managed Agents is Anthropic's offering for cloud-hosted agents. Yusuke Kaji, General Manager of AI for Business at Rakuten, drew several before-and-after contrasts when Anthropic interviewed him about adopting it. All figures here are his.

| Area | Before | After |
|---|---|---|
| Infrastructure | Built from scratch by Rakuten's engineers | Scalability and reliability handled by Managed Agents |
| Delegation | Work broken into well-defined chunks | Objective or end state shared; agent chooses the tasks |
| Major releases overseen by product manager Shoko Sakamoto | Took a quarter | Every two weeks |
| Initial critical errors in the memory pilot | Baseline | Down 97% |
| Cost and latency in the memory pilot | Baseline | Down more than 30% |

Each row has context. The in-house infrastructure came from an early bet that moving beyond chat-based AI interaction would demand persistent compute, memory and storage. Kaji said the effort was significant but right at the time, because nobody else had built it yet.

The delegation shift depended on agents that could work for hours. Kaji summarized it as "we delegate goals, not tasks" and said it let Rakuten validate more hypotheses without investing as much cost and time.

The release figure describes the products Sakamoto managed using agents, and Kaji added that she kept the growth financially sustainable. The error, cost and latency figures come from a pilot of agents with memory, which remembered what went wrong in past sessions and avoided repeating it. Kaji reported no loss in output quality.